"카페24 매출·전환율 개선 스킬 - Automations.app" is a plugin listed in the Claude marketplace. Its Korean title translates as "Cafe24 sales and conversion rate improvement skills." Automations.app made it, and the listing carries the "Anthropic verified" mark. By the listing's description, the plugin is a set of 10 skills written in Korean, and their aim is to raise the sales and the conversion rate of online shopping malls that run on Cafe24 (카페24).